Selecting your bucket doesn't guarantee that data goes there right away. In the Enterprise Frontier Safeguards beta on Claude Platform on AWS, Anthropic-managed storage might still receive Sealed Safety Data, meaning encrypted prompts, responses, and model reasoning, until the selection takes effect. That holds even for a newly created workspace and even under a Legacy Zero Data Retention arrangement. Limit the workspace to test requests free of sensitive data during this gap. Keep doing so until 10 minutes after your bucket's first new object appears under `slab/` or `safeguards-data/slab/`.